**Filling a new vault and reviewing its contents**

Once a vault exists in Claude Managed Agents (beta), the next task is to store secrets in it, such as an MCP credential or an `environment_variable` credential. Each one is made with a `POST` to `/v1/vaults/{vault_id}/credentials`. To review which credentials that vault now contains, the developer sends `GET` to the identical path. These two calls are CreateCredential and ListCredentials, respectively.